**Q: JSON Schema beginner here. In a Claude API tool, how do I say "this input may be skipped, but if given it has to be one of two words"?**

Leave the property out of the `required` array and list the permitted values in `enum`. This weather tool does both for `unit`:

```json
{
  "name": "get_weather",
  "description": "Get the current weather in a given location",
  "input_schema": {
    "type": "object",
    "properties": {
      "location": {
        "type": "string",
        "description": "The city and state, e.g. San Francisco, CA"
      },
      "unit": {
        "type": "string",
        "enum": ["celsius", "fahrenheit"],
        "description": "The unit of temperature, either 'celsius' or 'fahrenheit'"
      }
    },
    "required": ["location"]
  }
}
```

Because only `location` appears in `required`, it is the one mandatory string. The `unit` string is optional, and when present it must be `celsius` or `fahrenheit`. The whole object goes in the request's top-level `tools` parameter.